**Q: Weekend project, nothing measuring output quality. Which Claude API savings can I go after now, and which have to wait?**

Go after the free wins now. These lower what you pay without lowering output quality: prompt caching, input-token hygiene, loop hygiene, output-token hygiene, and batch processing. They are safe to propose even when no eval exists.

The tradeoff levers have to wait. Budgets, effort, model choice, and multi-model architectures each exchange cost for intelligence, so every one of them is marked "needs an eval before applying". A missing eval therefore does not stop Claude API cost optimization. It limits the work to free wins until you have an eval that can show whether a tradeoff hurt quality.